**How an MCP client says it wants no more subscription notifications**

An HTTP client of a Model Context Protocol server has a response stream for its subscription, so it can end delivery just by closing that SSE (Server-Sent Events) stream. A STDIO client has one shared channel and no per-request stream to close, so it needs an explicit message. That message is `notifications/cancelled`, pointing at the ID of the `subscriptions/listen` request. Once it arrives, the server is required to cease notifications for the named subscription. These rules reflect SEP-2575 (created 2025-06-18) as accepted, and the current MCP specification governs if it has since changed.